**Will talking to the Claude support bot use up my messages or budget?**

*I've been avoiding the help chat because I assumed the bot is AI, so every message must count against my Claude usage. I'm close to my limit. Am I right to hold off?*

That assumption is wrong, so go ahead and ask. Fin, Anthropic's AI support bot in the support messenger, doesn't affect your Claude usage or your spend limits. To reach Fin from Claude, click your initials or name in the lower left corner, select "Help," then "Get help," and click "Send us a message." In the Console, click your initials or name in the lower left corner and choose "Get help." Fin is available to Free users as well as paid plans.